Before rolling out an AI partner to his product managers, an IT administrator named Tomasz wants a checklist of every kind of company system that it can be hooked up to.

For the product-management plugin in the anthropics/knowledge-work-plugins repository, that checklist has ten entries, called connector categories: calendar, chat, competitive intelligence, design, email, knowledge base, meeting transcription, product analytics, project tracker and user feedback.

Every category comes with a matching placeholder, made of two tildes and the category name, such as `~~calendar`, `~~knowledge base` or `~~user feedback`. The plugin's files use the placeholder to mean whichever tool the user connects in that category, because the workflows are described by category rather than by product. Tomasz can go down the ten names, write his company's tool beside each one, and check which of those tools have an MCP server.